An in-house M&A lawyer has run two hundred target contracts through an automated review and worries that two agreements with nearly identical assignment wording may have been labelled differently. The `/tabular-review` skill in the corporate-legal plugin (GitHub repository anthropics/claude-for-legal) has a step for this worry. The skill builds a table with one row per document and one column per data point. It first fans out, giving each document to its own sub-agent, and the sub-agents work in parallel. Step 4, "Normalize", comes after that fan-out and tells Claude to read the whole table column by column. According to the skill, this pass catches the failure mode of every tabular review tool: the same clause interpreted inconsistently across documents.